Reply.io MCP for Claude, a plugin in the Claude marketplace, reaches the configuration side of a Reply.io account as well as its sequences and contacts. Users can manage mailboxes, warm-up, signatures, sending limits and domain blacklists through Claude. They can also set up automation triggers, tasks, call settings and CRM integrations.